**The `skills` option as a first check in the Claude Agent SDK**

The `skills` option on `query()` controls which Agent Skills Claude can invoke in the main conversation of a Claude Agent SDK session. A skill is a `SKILL.md` file that the SDK discovers on disk. When `skills` holds a list of names, Claude can invoke only the skills on that list. If a discovered skill is going unused, check this option first and confirm that the skill's name appears in it.

```python
from claude_agent_sdk import ClaudeAgentOptions

# Python: Claude can invoke pdf and docx, and no other skill
options = ClaudeAgentOptions(skills=["pdf", "docx"])
```